Clementine, Syracuse University's natural language class search tool built on Claude Opus 4.6, took over from an older search system that matched keywords. Anthropic's case study illustrates the old system's weakness with one query: a student who typed "AI" would be shown painting classes, because those two letters appear inside the word "painting."